The Mapbox connector for Claude comes with a set of named tools, shown on its Claude marketplace listing. Among them are `directions_tool`, `matrix_tool`, `isochrone_tool`, `map_matching_tool` and `elevation_tool`. The same list also holds `category_search_tool`, `category_list_tool` and `ground_location_tool`. The connector links Claude to Mapbox's location infrastructure, which covers live maps, place search, routing and current location data.